`vendor-ai-review` and `reg-gap-analysis` are two commands in the `ai-governance-legal` plugin from Anthropic's claude-for-legal repository.

```
/ai-governance-legal:vendor-ai-review [vendor/file]
/ai-governance-legal:reg-gap-analysis [regulation]
```

The first reviews a vendor AI agreement against the team's governance positions. The second diffs a new regulation or piece of guidance against current policy and practice, then produces a remediation plan.